A code execution container in the Claude API is not limited to the request that first used it. The container, which is the isolated environment where the code execution tool runs Claude's code, persists for 30 days and can be reused across requests. Reuse maintains state such as files. To reuse one, extract `container.id` from a response and pass it to subsequent requests.